**Which instructions Claude has when you start in `shop/api/`**

Starting Claude Code one level inside a repository gives Claude the instructions from that level and above right away, while deeper ones wait. With a repository `shop/` and a launch in `shop/api/`, anything written for `tests/` stays out of context until Claude reads, writes, or edits another file in that folder, which brings in `shop/api/tests/CLAUDE.md`. What is present from launch is `shop/CLAUDE.md` first, `shop/api/CLAUDE.md` second, and `shop/api/CLAUDE.local.md` third.